**Keeping a conversation on a model without async tool support**

To stay on a model that rejects async tools in the Claude Messages API, every tool call in the history needs exactly one final result, and the wait tool must leave `tools`. Finish or end whatever is still running, then put the output worth keeping where each call's first result was, omitting any "still running" wording. Follow-up results go away, along with emptied `user` messages, and a history ending on Claude's response gets a new `user` message. Threads need an edited copy replayed through a new create request. This rewrite, turning async calls into ordinary calls, costs cached content and can fail the prefix check on thinking blocks.